**`parentTaskId` and `childTasks` in SEP-1686**

`parentTaskId` and `childTasks` were optional fields that the Model Context Protocol (MCP) proposal SEP-1686 (created 2025-10-20) sketched for possible future nested tasks. They would extend the task status response, shown here as non-normative TypeScript:

```typescript
{
  taskId: string;
  status: TaskStatus;
  keepAlive: number | null;
  pollFrequency?: number;
  error?: string;

  // Extensions for nested tasks
  parentTaskId?: string;
  childTasks?: Array<{
    taskId: string;
    toolName: string;
    arguments?: object;
  }>;
}
```

Each child's `taskId` would be pre-generated. The proposal said its task metadata and status lifecycle were designed to be forward-compatible with these extensions. It is a historical record, and the current MCP specification is authoritative.